**An automatic resume failed halfway through a long turn. If I retry, I only pay for the remaining part, correct?**

No. On a message thread (beta) in the Anthropic TypeScript SDK, an automatic resume continues a turn that stopped early. Once such a resume fails, or once you leave its stream, trying again starts the call over. Output is billed again, and tools can run again.

Some state survives. The thread keeps that call's container, and it keeps the call's `system` and `tools` if that call created the thread. The call's other params and options are not kept, so pass them again. If the call started that container, first use `thread.update()` to set `container` to `null`, or to just `{ skills: [...] }` if it has skills.